Running in a freshly built container with no configuration files at all, Yusuf's agent still picks up his organization's settings. He searches the image twice and finds nothing to delete.

The settings are not on disk. The Claude Agent SDK fetches server-managed settings on an eligible configuration when the session authenticates with a qualifying credential. Examples of such credentials are an organization OAuth login, a directly configured API key, and a `user_oauth` Anthropic profile. The fetch happens regardless of `settingSources` (`setting_sources` in Python), the option that selects user, project, and local settings, so passing an empty array does not stop it.

Yusuf cannot disable server-managed settings from the SDK. An Owner in his Claude organization controls them, so that is the person to ask when a setting gets in the way of his agent.